In #it-helpdesk, employees post questions and wait, forgetting to type Claude's name. Marcus, the technician who looks after the channel, has been tagging Claude by hand under each question. Down the hall, a sales lead has the reverse complaint: Claude answers in her channel when nobody called on it.

One setting covers both cases in Claude Tag, Claude in Slack. **How Claude participates**, on a channel's Configure page, controls whether Claude replies in that channel without an @-mention. These are called automatic replies.

Marcus opens the page from the **Configure** link in the footer of any Claude reply in #it-helpdesk, or sends `@Claude !configure` there, and turns automatic replies on through that setting. The sales lead turns them off for her own channel. Each must be signed in to their Claude organization on claude.ai, and an admin may have made the page read-only for members.